**The External Storage `delete` call (Admin API, Python SDK)**

`delete` removes an External Storage, Anthropic's record of your bucket for customer-owned storage in Enterprise Frontier Safeguards (beta). It succeeds only if no workspace has ever used the bucket, in which case the status is `pending_configuration` or `available` and Anthropic deletes the record at once. Your bucket and Anthropic's grants are left in your Google Cloud project.

```python
client = anthropic.Anthropic()

deleted = client.beta.organization.external_storage.delete(
    "estrg_01SDCCSbTxrXDpWc1phhtcfK"
)

print(f"id: {deleted.id}")
```